# Loud and silent incompatibilities in Claude Fable 5.2

Some changes between Claude Fable 5.1 and Claude Fable 5.2 announce themselves with an error, and at least one produces no error at all. The two kinds call for different testing.

**Edited history is rejected.** Before accepting a thinking block, the API runs a prefix check, which asks whether anything that precedes the block has changed since the model produced it. The check spans the `system` prompt, the `tools` and all earlier messages. Claude Fable 5.2 answers a failed check with a 400 error containing `The block is bound to a different conversation`. Applications that assemble their own `messages` array should run the prefix check test from the Claude Fable 5.2 and Claude Mythos 5.2 migration guide to learn whether they alter past turns. Requests built by Claude Code, claude.ai, Claude Managed Agents or the Claude Agent SDK need no change.

**The older computer use tool is rejected.** Declaring `computer_20251124` with Claude Fable 5.2 also yields a 400 error. Amazon Bedrock is the one platform where this doesn't happen. On all the others, the replacement to declare is `computer_toolset_20260801`.

**Lost reasoning is silent.** Thinking blocks written by Claude Fable 5.2 are unreadable to most other models. A conversation handed from Claude Fable 5.2 back to Claude Fable 5.1 has those blocks dropped, and no error is raised. Error monitoring therefore won't reveal the loss. Any system in which a router or a fallback shifts a conversation from one model to another needs a deliberate review of its possible switches to establish which ones keep the reasoning.